An IT manager at an architecture practice tries to set up a new area for a design group, linked to the practice's own storage. The request fails with a message about capacity, so she begins looking at how full her bucket is.

The shortage is on Anthropic's side. Create Workspace, a beta endpoint of the Claude API (`POST /v1/organizations/workspaces`), returns `storage_capacity_reached` with HTTP 400 when Anthropic has no room for the External Storage at the moment. The code appears in the response body at `error.details.error_code`.

The remedy is to contact her Anthropic account team. If she automates Workspace creation, the script can flag this code for a person to raise with the account team. External Storage is set through `inference_data_privacy`, which requires `efs-2026-10-01` in the `anthropic-beta` header.